Priya manages a support team at a furniture retailer, and she has been forwarding scattered blog posts to colleagues who ask what AI can and cannot do. She would rather point them to one course with a clear start, a clear finish and something to mark the end.

Claude Academy has a course that fits, called "AI Capabilities and Limitations". It is made up of 13 lessons, so Priya can tell her team how many steps lie ahead. After the lessons comes a Course Quiz, and the course outline closes with a completion badge.

Her instructions to the team are short: open "AI Capabilities and Limitations" on Claude Academy, begin with the lesson "Intro to AI Capabilities and Limitations", work through all 13 lessons, and then take the Course Quiz.